**Plugins that change or disappear between sessions**

In a third-party (3P) deployment of Claude Desktop, a new local Code session may run newer hooks and MCP servers with no prompt, and a plugin that was withdrawn may be gone together with its saved data. Both effects trace to a plugin marketplace whose auto-update is switched on in Claude Code. Local sessions began updating plugins automatically from such marketplaces in v7.37095.0, dated 2026-11-24. The change left `allowedPluginMarketplaces` entries alone.